**Format rules for `web_fetch` domain lists**

`allowed_domains` and `blocked_domains`, on the Managed Agents `web_fetch` override in `agent_toolset_20260401`'s `configs`, take plain hostnames such as "docs.example.com", with no scheme, port or path. Each list holds at most 64 entries. An empty list is rejected, so omit the field when you have nothing to list. Only one of the two fields may be used at a time. These rules apply to the Claude API's beta Create Agent endpoint (`POST /v1/agents`, `anthropic-beta: managed-agents-2026-04-01`).

```json
{"name": "web_fetch", "allowed_domains": ["docs.example.com"]}
```